Lena, a backend developer, fixes bugs by copying code into a chat window, pasting the suggestion back into her editor, running the tests herself and then committing. Her partner, a photographer, has a different chore: hundreds of files on his desktop that need sorting and renaming.

Claude Code fits both of them. It is an agentic coding tool, meaning that it carries out actions itself: it can directly edit files, run commands and create commits. Lena can describe the bug and have Claude Code change the files, run her test command and create the commit, with no copying back and forth. Claude Code is designed for developers, but it can be used for all kinds of file manipulation on a desktop, so the photographer can use it for his folder cleanup even though no software project is involved.